A volunteer at a local history society has spent a month feeding old parish newsletters through a flatbed scanner. She now has a folder of PDF files, but each page is only a picture. Typing a family name into the search box finds nothing, and she cannot highlight a paragraph to paste it into the society's catalogue.

GetSearchablePDF is a plugin for this problem. It is listed in the Claude marketplace, made by Superdocs, and marked "Anthropic verified". According to its listing, it turns scanned PDFs and images into searchable PDFs with selectable, copyable text. That covers her scanned newsletters and also pages saved as image files. The result is still a PDF, but one in which she can search for a name, select the matching lines and copy them. The plugin's listing is at https://claude.com/marketplace/plugins/getsearchablepdf.